Rafael is building an internal dashboard for a company that resells Claude inference to business customers. An account manager asks him to show where each customer stands in Anthropic's Enterprise Frontier Safeguards program, and he has to find which data holds that answer.

In the User Profiles API on the Claude platform, it is the `UserProfileEfsProgram` object. It gives a user profile's standing in Enterprise Frontier Safeguards, a program under which Anthropic approves the entity that the profile represents and may approve any of the program's features. The object has two fields:

```
features: map[UserProfileEfsFeature]
status: UserProfileProgramStatus
```

The two fields match the two kinds of approval. `status` holds Anthropic's decision on the entity itself, while `features` holds the program's features, each a `UserProfileEfsFeature` object. Rafael's dashboard shows both, since an `active` status does not mean that any one feature is approved.